**Declaring a weather lookup that an agent can request**

Say an agent should be able to ask for the current weather in a city, with your code doing the lookup. Claude needs a name to call, a description of the operation, and a schema stating that `location` is a required string. In the Python SDK for Claude Managed Agents (beta), those go in one item of `tools`:

```python
weather_tool = {
    "type": "custom",
    "name": "get_weather",
    "description": "Get current weather for a location",
    "input_schema": {
        "type": "object",
        "properties": {
            "location": {"type": "string", "description": "City name"},
        },
        "required": ["location"],
    },
}

agent = client.beta.agents.create(
    name="Weather Agent",
    model="claude-opus-5-6",
    tools=[weather_tool],
)
```

No built-in toolset is listed, so the agent has none. The `"type": "custom"` value marks the item as a custom tool.